# Decision guide: who should be able to open a shared Claude chat?

Chats with Claude are private by default. Sharing one produces a snapshot of the conversation, and the audience depends on the sharing method and on your plan.

**You want anyone you hand the link to to read it.** Use a public link. Access follows the link itself: anyone who has it can view the snapshot. This option doesn't exist for users on Team and Enterprise plans.

**You want a named set of readers.** Claude has a separate option to share a chat with specific people, whom you invite by email. Choose it over a public link when only certain people should get in.

**You are on a Team or Enterprise plan and your readers are colleagues.** Sharing with other members of the same organization is the default, and by default it is the only audience available.

**You are on a Team or Enterprise plan and your reader works elsewhere.** Public sharing is still unavailable, but an admin can allow users to invite specific people outside the organization.

**Your chat has an attached file.** The general rule is that the file is left out of the snapshot and remains private. One exception applies to Team and Enterprise plans: members of your organization may be able to open the chat's files and continue the chat on their own. A member who continues it keeps a copy of its files, so factor that in before sharing a chat with attachments inside your organization.